**Restricting Claude Code to organization-deployed hooks**

Claude Code can load hooks from several places: a developer's user settings (`~/.claude/settings.json`), project settings (`.claude/settings.json`), local settings (`.claude/settings.local.json`), installed plugins, and managed settings, which are the settings an organization deploys. By default, hooks from every one of these scopes and plugins run. The Boolean setting `allowManagedHooksOnly` narrows that to the hooks the organization deploys. It is valid only in managed settings, and leaving it unset has the same effect as `false`.

```json
{
  "allowManagedHooksOnly": true
}
```

With this in `managed-settings.json`, three groups of hooks still run: those defined in managed settings, those the Agent SDK registers in process, and those belonging to plugins that managed settings force-enable through `enabledPlugins`.

The plugin exception is matched on the complete `plugin@marketplace` ID. A plugin that shares the name but comes from another marketplace remains blocked, so an organization can publish vetted hooks in its own marketplace and shut out the rest. A mod, meaning a plugin whose code registers hooks, has one more condition: inside a force-enabled plugin it loads only when it counts as the organization's mod.

The blocked group covers user, project, and local hooks, hooks declared in agent frontmatter, and the hooks and mods of all other installed plugins. Mods built into Claude Code are unaffected and keep running. An administrator who wants to block users' mods and nothing more sets `allowManagedModsOnly` instead.

Two hook-like settings narrow as well. Claude Code reads `statusLine` (a custom status line) and `fileSuggestion` (a custom file suggestion command) from managed settings only while `allowManagedHooksOnly` is `true`.